Running two unreleased Linked billing apps on Claude Platform (beta) means naming testers twice. A person who may link an organization to the first app is refused by the second until you add them there too, and neither app can have more than 10 such people. The names are kept separately for every app, in its own **Test users** list.